Claude for Manufacturing declares only one of its four connectors. Microsoft 365, Oracle NetSuite and Infor M3 are connectors the user enables in Claude, so the plugin declares none of them; NetSuite's and M3's addresses are specific to each account. Autodesk Fusion is the exception. It is declared in the plugin's `.mcp.json` file at a local address, because Fusion's MCP server runs inside the desktop app on the user's machine rather than in the cloud.